**Our repo already has an AGENTS.md with all our instructions for coding agents. I was told Claude Code only looks at CLAUDE.md, so do I have to copy everything over?**

No, you can keep the file you have. Claude Code can read a repository's `AGENTS.md` files in place of CLAUDE.md and use them as the project instructions. CLAUDE.md is the markdown file in which you normally give Claude Code persistent, team-shared instructions such as project architecture, coding standards and common workflows, and an existing `AGENTS.md` can fill that role for the project. The belief that Claude Code works only with files named CLAUDE.md is mistaken.